**Test assertions for a billing token response**

A test that expects the requested scope to be echoed back fails against Claude Platform OAuth (beta). For a `billing:attribution` connection, three checks hold after a code exchange and after a refresh alike. The lifetime is up to 1 hour, so `expires_in` never exceeds `3600` seconds. The `token_type` is `Bearer`. And even when the app requested `billing:attribution offline_access`, the `scope` field contains `workspace:inference`.